**A teammate told me the Drata plugin for Claude has no way of deleting anything. True?**

No, that is mistaken. Four of the 24 tools that the Drata plugin lists in the Claude marketplace are delete tools: `Drata_deleteEvidence`, `Drata_deleteEvidenceArtifact`, `Drata_deleteRisk` and `Drata_deleteVendor`. Two of them concern evidence, one for evidence itself and one for an evidence artifact, while the other two concern risks and vendors. The delete tools do not mirror the create tools exactly. Evidence, risks and vendors each have both a create tool and a delete tool, but `Drata_createControl` has no matching delete tool for controls in the listing.